Which hop varieties could replace one that's in short supply? A developer making a sourcing assistant for craft breweries passes that question to Claude and then has a brewer re-check every claim by hand, because nobody defined what a finished answer should contain.

Claude's latest models (Anthropic's prompting guidance covers Claude 4.6 and later models and Claude Haiku 4.5) find and synthesize information from multiple sources effectively. Anthropic recommends three practices for research:

1. **Provide clear success criteria.** Here that could be three substitutes, each with flavor notes and a named supplier.
2. **Encourage source verification.** Ask Claude to verify information across multiple sources, so one grower's page isn't the only basis for a claim.
3. **Use a structured approach for complex tasks.** For a broader supply study, have Claude develop competing hypotheses, track confidence in progress notes, and self-critique its plan.